# Two cases that skip the usual quick fix

Requests that turn thinking off form one exception to the standard remedy for a thinking block rejected by the Claude API as "bound to a different conversation." The other exception is a history from which a secret, personal data, or injected text has been deleted. The standard remedy on models with preserved thinking, such as `claude-sonnet-5-6`, is the beta setting `prefix_mismatch_behavior: "drop_block"`, which has the API discard invalid blocks. In these two cases, don't use that step. Strip the thinking out of the history by hand instead.